Front-end code often wants the same conveniences the server has: a callback for each text delta and the finished Claude message at the end. Both are available in the browser, without an API key, once the server relays the stream using `new Response(stream.toReadableStream())`. The Claude TypeScript SDK call that reconstructs it is `MessageStream.fromReadableStream(res.body!)`. Thinking and tool-call events reach the browser too in this setup, so a server that must keep them from users has to send the text alone.

```typescript
import { MessageStream } from "@anthropic-ai/sdk/lib/MessageStream";

const relayed = MessageStream.fromReadableStream(res.body!); // res: the relayed response
relayed.on("text", (delta) => console.log(delta));
const done = await relayed.finalMessage();
```